Purple gradients, "generic rounded everything" and the "AI app" look are three styles that the coding agent building Canopy, a JIRA-like project management app, is told to avoid. The instruction is the last entry in a list that otherwise names positive influences, such as Linear's clean, modern aesthetic and forest/nature color palettes. That list is the design references of `prompts/canopy/BUILD_PLAN.md`, the Canopy build plan in riv2025-long-horizon-coding-agent-demo, which Anthropic built for the AWS re:Invent 2025 demo and has since archived.